Fatima, a research coordinator on a Mac, saved her API key in the project's settings file, yet her desktop chat app behaves as though the key were missing.

Claude Desktop does not read the shell's environment or `.env`. For Anthropic's MCP server quickstart for Claude Managed Agents (`managed-agents/mcp-server-typescript`), the values go in the `env` block of a `managed-agents` entry under `mcpServers`. On macOS she adds this to `~/Library/Application Support/Claude/claude_desktop_config.json`:

```json
{
  "mcpServers": {
    "managed-agents": {
      "command": "/absolute/path/to/bun",
      "args": ["run", "/absolute/path/to/managed-agents/mcp-server-typescript/src/server.ts"],
      "env": {
        "ANTHROPIC_API_KEY": "<your key>",
        "CLAUDE_ENVIRONMENT_ID": "<from step 1>"
      }
    }
  }
}
```

The paths to `bun` and `src/server.ts` are absolute. `CLAUDE_ENVIRONMENT_ID` is the ID returned earlier by `ant beta:environments create`. After saving the file, she restarts Claude Desktop.